**Subscribing to a chosen video quality in the Zoom Video SDK**

Subscribing to a user's video at a set quality, such as 720p, can be done with either `renderVideo` or `attachVideo` on the stream. In both calls the last argument names the quality. The available levels are numbered 0 to 4: Video_90P (0), Video_180P (1), Video_360P (2), Video_720P (3) and Video_1080P (4). The HD Video Resolution guide in the partner-built Zoom plugin, from Anthropic's knowledge-work-plugins repository, gives these as the values of the `VideoQuality` enum.

```javascript
await stream.renderVideo(canvas, userId, 1280, 720, 0, 0, VideoQuality.Video_720P);

await stream.attachVideo(userId, VideoQuality.Video_720P);
```